**Where `bootstrapHeaders` and `bootstrapHeadersHelper` are read from**

`bootstrapHeaders` and `bootstrapHeadersHelper`, the keys that supply authentication headers for Claude Desktop's fetch from a bootstrap server, are read from only two places: device management or the local configuration file. The app never takes them from the bootstrap response. Header values appear masked in the diagnostic report. Origin pinning applies to this request-headers mode exactly as it does to device-code mode, where the bootstrap server acts as the authorization server.